Two features share one Python process at a sports-news site: a headline writer and a match-recap writer, each with its own Claude client. The developer tuning recaps wants only that client's request records sent to a destination she picks, without rearranging the rest of the application.

The Anthropic Python SDK lets a single client be given a specific OpenTelemetry tracer provider. A tracer provider creates spans, the records of individual operations, and its span processors decide where they go. Passing it under the `tracer_provider` key of the client's `open_telemetry` option makes that client use it.

```python
from anthropic import Anthropic
from opentelemetry.sdk.trace import TracerProvider
from opentelemetry.sdk.trace.export import ConsoleSpanExporter, SimpleSpanProcessor

provider = TracerProvider()
provider.add_span_processor(SimpleSpanProcessor(ConsoleSpanExporter()))

recap_client = Anthropic(open_telemetry={"tracer_provider": provider})
```

Here the chosen provider prints to the console, so the Claude API calls made through `recap_client` appear there as spans.